**Finding the identifier needed to download a Skill's output**

Downloading a document that Claude made with an Agent Skill requires its identifier, which is nested several levels into the Messages API response. With the Python SDK and a current code execution tool version, walk through the response's content blocks and keep those whose type is `bash_code_execution_tool_result`. Within them, confirm that the inner type is `bash_code_execution_result`, and iterate over `block.content.content`. The attribute to read on every item is `file_id`, which the Files API accepts for download.

```python
file_ids = []
for block in response.content:
    if (block.type == "bash_code_execution_tool_result"
            and block.content.type == "bash_code_execution_result"):
        for output in block.content.content:
            file_ids.append(output.file_id)
```